**Q: An employee left a laptop on a train. Does the Anthropic CLI have anything for signing a member of our organization out everywhere?**

It does. Anthropic CLI (`ant`) 2.7.0, released on 2026-11-05, added support for signing organization members out everywhere. It was an API feature and the only feature in that release.

Confirm that your installed version is 2.7.0 or later before looking for it. The release just before it, 2.6.0 from 2026-11-04, added Microsoft Foundry support and an `ids` filter to list workspaces, but it predated the sign-out support.